**I added a skill under `.claude/skills/` in my repo, but my Claude Code GitHub Action workflow has only the one step. How do I get it to run that skill?**

Add a checkout step first. Skills kept in your repository's `.claude/skills/` directory have to be present on the runner, and `actions/checkout` is what puts them there, so it must come before the `anthropics/claude-code-action` step. Then set `prompt` to the skill's name with a leading slash.

```yaml
steps:
  - uses: actions/checkout@v6
    with:
      fetch-depth: 1
  - uses: anthropics/claude-code-action@v1
    with:
      anthropic_api_key: ${{ secrets.ANTHROPIC_API_KEY }}
      prompt: "/skill-name"
```

Replace `skill-name` with your skill's actual name. The `/skill-name` form is for repository skills, while skills packaged in a plugin use the namespaced form `/plugin-name:skill-name`.